**Maven master password files in srt on Windows**

`settings-security.xml` and `settings-security4.xml`, kept in `%USERPROFILE%\.m2`, are Maven's master password files. Under the profile read grant of the Anthropic Sandbox Runtime (srt) Windows alpha, which opens parts of the user's profile to sandboxed commands, both are readable by design. Because `settings.xml` in the same directory is readable too, a sandboxed command can decrypt the passwords stored in it.